**One spend limit message, two possible caps**

During a busy launch week, a support team lead sees Claude stop working in her Slack channel and post this:

> You've reached a Claude Tag spend limit. A Claude.ai organization owner can raise it in Claude.ai admin settings. Once the limit is raised, mention me to retry.

She assumes the entire company has run out. That may not be so. Claude Tag is Claude working in Slack, and this message means usage hit a spend limit that an admin set. The limit can apply to the whole organization or to that one channel, and the message reads the same in both cases, so its wording can't tell her which cap was reached.

Her next step is to ask the person who manages the organization's Claude account at claude.ai to raise the limit, then mention Claude in the same thread.